A nightly job that has an agent reconcile invoices sometimes hangs after recovering from a dropped connection. The agent finished its work, yet the worker keeps waiting. The loop begins with a line that calls `continue` for any event it has already seen.

That line is the bug. In a Claude Managed Agents reconnect, the client reads session history and then tails the live stream. If the terminal event, the one that signals the end, was in the history response, its ID is already recorded. An early `continue` then skips the exit checks and the loop never ends.

Deduplication should guard only the app's `handle(event)` call, while terminal checks run on seen events too. In the TypeScript SDK:

```ts
for await (const event of stream) {
  if (!('id' in event)) continue
  if (!seenEventIds.has(event.id)) {
    seenEventIds.add(event.id)
    handle(event)
  }
  if (event.type === 'session.status_terminated') break
  if (event.type === 'session.status_idle' && event.stop_reason.type !== 'requires_action') break
}
```